**`contactCenterSMS`**

`contactCenterSMS` is the operation ID for sending an SMS through the Zoom Contact Center API. It is a POST request to `/contact_center/sms`, relative to the base URL `https://api.zoom.us/v2`. In the endpoint inventory of the Zoom plugin in Anthropic's knowledge-work-plugins repository, it is the only operation under the SMS tag, and its summary reads "Send an SMS".

```
POST /contact_center/sms
```